Whenever a renewal of Claude credentials returns anything but success, a campground-reservation assistant discards the stored token and flags the campground for reconnection. Today a `429` set that off for a dozen campgrounds.

Discarding was unnecessary. With Linked billing, which belongs to the Claude Platform OAuth beta, a `429` on a token refresh at `auth.claude.com` revokes nothing. The refresh token (the credential exchanged for a new pair of tokens) hasn't been replaced, so the assistant keeps it, waits, and sends the same one again. If the response has a `retry-after` header, the wait is at least as long as that header says. A `429` may arrive without the header, and then the app backs off on its own before resending. Anthropic's full refresh sample reports a `429` as an error, so the developer writes this wait and resend.